# Lab exercise: free text and typed values from one session

**Aim.** Get a streamed answer and a Swift value from Claude Sonnet 5 through Claude for Foundation Models, a beta Swift package that lets Apple's `LanguageModelSession` talk to the Claude API. You need Xcode 27 (beta) and an OS 27 beta target.

**Part 1: credentials.** App Attest doesn't run in the Simulator, so use a Developer API key scoped to one workspace:

```swift
let model = ClaudeLanguageModel(name: .sonnet5, auth: .apiKey("YOUR_API_KEY"))
```

Treat this line as lab equipment. If it ships, anyone can extract the key and spend your account's money, which is why a release build uses App Attest or a proxy. Pass `model` as the `model:` argument of a `LanguageModelSession` named `session`.

**Part 2: streaming.** Run the loop and watch the console.

```swift
let stream = session.streamResponse(to: "Explain how tides work.")
for try await partial in stream {
  print(partial.content)
}
```

*Observe:* each printout repeats the earlier text and extends it. An element is a cumulative snapshot of the response so far, not a delta, so a label should be overwritten with `partial.content` rather than appended to.

**Part 3: a typed result.** `@Generable` marks a type that the model can produce, and `@Guide` describes a property.

```swift
@Generable
struct Flashcard {
  @Guide(description: "Question side") var front: String
  @Guide(description: "Answer side") var back: String
}

let response = try await session.respond(to: "Make a card about tides.", generating: Flashcard.self)
print(response.content.front)
```

The value comes back through Claude's structured outputs feature.

**Check your understanding.** What happens with a model whose declared capabilities omit structured output? The package throws `LanguageModelError.unsupportedGenerationGuide` rather than quietly degrading. Every compiled-in model constant, `.sonnet5` included, has the capability.